Small catering businesses upload menus as Word files and price sheets as Excel workbooks to a quoting assistant. The developer planned to forward each upload to Claude untouched, the same way the app already forwards PDFs.

That plan doesn't work for these formats. The `document` block, which is the Claude Messages API content block that carries a source document, doesn't support some file types, and .docx and .xlsx are two examples.

The fix is a conversion step in the application. Convert each .docx or .xlsx file to plain text, then include the resulting content directly in the message content of the request. For the quoting assistant, that means extracting the menu wording and the price rows as text before calling the API. For citations, which link Claude's claims to supporting passages, the supported document types are plain text, PDF, and custom content.